**Reference: the word lists of Claude Code's privacy mod**

The privacy mod in Claude Code refuses a tool call that holds the signed-in account's email address together with a word that declares who is calling. These lists define such words, and the last one defines what can stand in for the address.

**`USER_AGENT_WORD`.** Covers `User-Agent`, `user_agent`, `--user-agent`, `-UserAgent`, a prefix of those flags, and `UA=`.

**`CLIENT_FLAGS`.** Covers `curl -A`, `wget -U`, and `-User` for PowerShell's web commands and for Windows PowerShell's `curl` and `wget` aliases of them. PowerShell's other dashes count too: the en dash, the em dash and the horizontal bar.

**`IDENTITY_WORD`.** Covers `set_identity`, `identity=` (and so `EDGAR_IDENTITY=`), `--identity` and `mailto=`. It also holds site words that catch an address given by position: `sec_edgar`, `edgartools`, `browse-edgar`, `from edgar import`, `import edgar` and `sec.gov`. A bare `edgar` is left off, since a person's name or home folder can be one.

**`FROM_FLAG` and `FROM_KEY`.** Both mark a `From` header. The first is `-H "From: ..."`. The second is a quoted `"From"` key, which counts after the word `headers`, so a mail API's body passes.

**`COMPUTED_ADDRESS`.** These expressions count as the address when one of the words above is on the same line: `git config user.email` in its usual spellings (unless it is given a value to set), `$GIT_AUTHOR_EMAIL`, `$GIT_COMMITTER_EMAIL`, and the names `CLAUDE_CODE_USER_EMAIL` and `CCR_SESSION_ACCOUNT_EMAIL`, the two variables that can hold the address in a cloud session, however the line reads them. The account's address itself counts with a word anywhere in the text.